**An empty `memory_id` on a knowledge document deletion**

A deletion record with an empty `memory_id` means that the deletion did not return the ID of the Claude Security knowledge document that was removed. Otherwise the field holds a memory ID like "mem_...". The same record names the `actor`, the `workspace_id`, and the scan project that held the document in `scan_project_id`. In the Claude Compliance API activity feed at `GET /v1/compliance/activities`, this record is the `ClaudeSecurityKnowledgeDocumentDeleted` object, whose type string is `claude_security_knowledge_document_deleted`.